**Two suffixed databases: which one is disposable?**

*I inherited our self-hosted Claude Managed Agents deployment. The runbook mentions one database ending in `_restored` and another ending in `_upgraded`. Are both just scratch copies?*

Only one of them is. Testing a backup uses a temporary database with the `_restored` suffix. You load the backup into it to see whether it loads cleanly, and you drop it when the test ends.

The `_upgraded` database is left behind by an actual restore. It holds whatever clients wrote between the backup and the restore, which is the data that the restore discarded from the running deployment. Dropping it is permanent, so keep it until you're sure that nobody needs those records.